Applied to a budget compliance check on 20 employees, programmatic tool calling collapses the work into a single script. This Claude API feature lets Claude call your tools from a code execution container (`code_execution_20260120` or later). The script performs all 20 lookups, filters the results, and returns only the employees who exceeded their limits. The traditional approach would take 20 separate model round trips and pull thousands of expense line items, hundreds of kilobytes, into context. Claude instead reasons over a few lines.